A freelance developer has inherited a warehouse application built on DevExpress WinForms components. It has tables of stock, a booking calendar, some graphs and a ribbon across the top, and he wonders whether a single Claude plugin deals with all of these parts.

The Dx Winforms plugin, made by DevExpress and listed in the Claude marketplace, provides DevExpress WinForms skills across fourteen named areas: Data Grid, Tree List, Pivot Grid, Property Grid, Charts, Scheduler, AI Chat, Data Editors, Loading Indicators, Layout Management, Ribbon and Bars, Accordion, Tab Control and MVVM Framework. He can match his screens against that list: Data Grid for the stock tables, Scheduler for the calendar, Charts for the graphs, and Ribbon and Bars for the commands at the top. All four are in the one plugin, which he adds with "Add to Claude".